An email that appears to come from Anthropic may leave its recipient worried and unsure where to turn. Writing back to one of Anthropic's official marketing addresses reaches an inbox that nobody monitors, so help has to be sought elsewhere. A person in that position can learn which options for further assistance are available by visiting the Claude Help Center guide titled "How to Get Support."